The **Cost** page of the Claude Console, at `platform.claude.com/spending/cost`, includes Claude Managed Agents (beta) sessions in the organization totals it displays. Its companion, the **Usage** page at `platform.claude.com/spending/api-usage`, counts session usage in its totals too. Work that agents do in sessions is therefore already part of the organization-wide numbers on both pages.